**Questions and answers: statistical and clinical abbreviations in the clinical-trial-protocol skill**

*What does the skill ask for?*
Step 4 of the clinical-trial-protocol skill, published in Anthropic's anthropics/healthcare repository, tells Claude to write Section 10.14 of a trial protocol as an alphabetical list of all abbreviations used, about 30 lines long, in the format "Abbreviation | Full Term".

*Can the skill's example list be copied unchanged?*
It is only an example, and the complete list has to be specific to the protocol.

*Which analysis and design terms does the example cover?*
It includes ANCOVA (Analysis of Covariance), MMRM (Mixed Model for Repeated Measures), ITT (Intent-to-Treat), PP (Per-Protocol), RCT (Randomized Controlled Trial), PRO (Patient-Reported Outcome) and SoA (Schedule of Activities). HR (Hazard Ratio), OR (Odds Ratio), CI (Confidence Interval) and SD (Standard Deviation) are listed too.

*Which laboratory and clinical terms appear?*
The example gives ALT as Alanine Aminotransferase, AST as Aspartate Aminotransferase, ANC as Absolute Neutrophil Count and CrCl as Creatinine Clearance. LVEF is Left Ventricular Ejection Fraction, and QTc is Corrected QT Interval. PK means Pharmacokinetics and PD means Pharmacodynamics.

*What about data collection?*
CRF stands for Case Report Form, eCRF for Electronic Case Report Form and EDC for Electronic Data Capture.

*How would entries look in the required format?*

```
ALT | Alanine Aminotransferase
CI | Confidence Interval
EDC | Electronic Data Capture
ITT | Intent-to-Treat
PK | Pharmacokinetics
```